**How do I tell whether our environment keys need rotating before we upgrade self-hosted Claude Managed Agents?**

Environment keys look like `sk-ant-oat01-...`. Anything an earlier release exposed keeps working until you replace it. Three situations call for replacement, and each can be fixed before the upgrade:

1. Someone passed an environment key to `cma-server-admin` where an ID belonged. It may be in the server log, so search your logs and replace each key you find.
2. Your own worker holds the server API key in an environment variable, where agents can read it. Remove it, then replace that key and your environment keys.
3. Your own workers use the `srt` sandboxing script, which let sandbox code read the environment key. Redo the script and its policy, then replace the key.